The drafting guidelines of the cim-builder skill, in Anthropic's Investment Banking plugin, set how a Confidential Information Memorandum (CIM) should read. The tone is professional, factual and compelling but not hyperbolic. The narrative explains why the business is attractive, defensible and positioned for growth. Charts and graphs show financial trends, market size and competitive positioning. Each claim needs supporting data, and the skill illustrates this by replacing "Strong growth" with "Revenue grew at a 15% CAGR from 2021-2024".